What Claude learns in a private channel stays out of the wider workspace, and access is separated along the same lines. From an engineering channel Claude can't read legal documents that weren't granted to that channel, and from a legal channel it can't get to code without a grant there. The separation comes from how Anthropic's Claude Tag assigns identities: every private channel gets its own, and public channels share a single one at the workspace level.